Where does the `environment_id` on a Claude Managed Agents session come from? It refers to an environment, and a developer creates one by posting a `name` and a `config` to `POST /v1/environments`. This cURL request, sent under the Managed Agents beta header, creates a cloud environment named `my-dev-env` with limited networking:

```bash
curl -X POST https://api.anthropic.com/v1/environments \
  -H "Content-Type: application/json" \
  -H "x-api-key: $ANTHROPIC_API_KEY" \
  -H "anthropic-version: 2026-10-21" \
  -H "anthropic-beta: managed-agents-2026-04-01" \
  -d '{"name": "my-dev-env", "config": {"type": "cloud", "networking": {"type": "limited", "allow_package_managers": true, "allow_mcp_servers": true}}}'
```